**Per-user IAM Identity Center authentication: which Bedrock provider fits**

When every user must authenticate individually through IAM Identity Center, the right choice in Claude Desktop on 3P (the third-party inference configuration of Claude Desktop) is the standard Amazon Bedrock provider. The other Bedrock option cannot meet that need, because it works only with a bearer token and has neither in-app AWS sign-in nor named-profile support. That bearer-token-only option is Bedrock Mantle, the provider for Amazon Bedrock's Anthropic-native API surface.